Suppose you have defined your own `add` tool as an `anthropic.ToolParam` named `addTool` and want it in a Claude API request. The `Tools:` field in the Anthropic Go SDK holds a slice of union values, so the definition has to be placed inside the union by pointer first. That union type is `anthropic.ToolUnionParam`, and the field for a custom tool is `OfTool`.

```go
params := anthropic.MessageNewParams{
    Model:     "claude-opus-5-6",
    MaxTokens: 16000,
    Messages:  messages,
    Tools:     []anthropic.ToolUnionParam{{OfTool: &addTool}},
}
```